A developer who has just written a prompt for classifying support tickets with Claude cannot easily tell how well it performs. Prompts frequently need to be tested and optimized before they are fit for production. Two steps supply the missing evidence: putting the classification prompt into a test production setting, and running evaluations on it.